# Reading Lifecycle Verbs on the Claude Platform

Announcements about the Claude Platform use several verbs for change. Cases from June and July 2026 show how each one played out.

**Deprecated.** Fast mode for Claude Opus 4.7 was deprecated on June 25, 2026, with removal scheduled for July 24, 2026. The error on `claude-opus-4-7` requests carrying `speed: "fast"` was tied to the removal date, and developers were directed to fast mode for Claude Opus 4.8.

**Removed.** Manual extended thinking, in which the caller sets `budget_tokens`, passed through two stages on two models. It was deprecated on Claude Sonnet 4.6 and removed on Claude Sonnet 5 (June 30, 2026), where adaptive thinking was on by default.

**Retired.** This verb applied to whole models. On June 15, 2026, Claude Sonnet 4 (`claude-sonnet-4-20250514`) and Claude Opus 4 (`claude-opus-4-20250514`) were retired, and all Claude API requests to them started returning an error. The recommended successors were Claude Sonnet 4.6 and Claude Opus 4.8 respectively. One path stayed open: researchers could request ongoing access through the External Researcher Access Program.

**Moved.** The management API for MCP tunnels, a research preview, moved on June 22, 2026 from `/v1/organizations/tunnels` on the Admin API to `/v1/tunnels` on the Claude API. The new location used the `anthropic-beta: mcp-tunnels-2026-06-22` header and the `workspace:manage_tunnels` WIF scope. The old one kept working during a migration window.

**Restored.** On July 1, 2026, Anthropic restored access to Claude Fable 5 and Claude Mythos 5.